**Q: Our self-hosted Claude Managed Agents deployment has several agents calling the same MCP gateway. How can the gateway tell them apart and give each one different permissions?**

Use agent identity. Your self-hosted Managed Agents server can sign a short-lived JSON Web Token (JWT) that names the agent making the call, and it sends that token along with the agent's MCP calls. The receiver, which is the MCP server or gateway on the other end, verifies the token against public keys that you publish at an issuer URL. Once the token checks out, the gateway knows which agent is calling and can grant that agent its own access. Setup involves choosing the issuer URL, creating a signing key, publishing the public keys, and adding an `agent_identity` section to the server's settings file.